# Briefing: how the StockPilot workshop collects feedback

In the StockPilot agent-decomposition workshop, feedback travels inside each attendee's pull request (PR). The submit-solution skill in the GitHub repository anthropics/cwc-workshops, which tells Claude how to help an attendee hand in their work, states that the PR description doubles as the workshop feedback form and that the PR is how facilitators see the approaches people took.

**What is asked.** Before touching git, Claude puts three questions to the attendee, either through AskUserQuestion or in ordinary conversation:

- "Which subagent approach did you go with for cycle 3?" The options given are callable_agents, spawn_subagent, inline, or something else.
- "What was the hardest part of the workshop?" The answer might be a specific cycle, a concept, the tooling or the timing.
- "One thing you'd change about it?"

Claude holds onto the answers, since they are written into the PR body later.

**What is ruled out.** The skill forbids dropping these questions to "save time", and its stated reason is that the feedback is the point. It sets two further prohibitions. The PR must not be opened until the attendee has seen both the diff and the body, and the commit must leave out `evals/reports/` and `.stockpilot_ids.json`.

**What the attendee hears at the end.** Once the PR exists, Claude hands over its URL and thanks the attendee. The skill also has Claude mention that facilitators read every PR and that the feedback directly shapes the next run of the workshop.